**Design Note: Model Assignment for an Internal Developer Assistant**

*Context.* The assistant has three parts: a chat panel where engineers ask questions, a service that edits code on request, and a background worker for large projects. We assign a different Claude model family to each part. Many teams split an application this way, with Claude Haiku for speed-critical user interactions, Claude Sonnet for the main business logic and Claude Opus for tasks that need deeper reasoning.

*Chat panel: Claude Haiku 4.5.* Engineers watch the panel while they wait, and Haiku is ideal for user-facing applications that need real-time interaction. Extended thinking, the option that lets the model think through a problem, stays in reserve. We enable it with a token budget only for the occasional harder question.

*Edit service: Claude Sonnet.* Changing code is this product's main business logic. Sonnet pairs strong coding ability with fast text generation, and many developers value how it makes precise edits to a complex codebase while leaving existing functionality intact.

*Background worker: Claude Opus.* Some requests are whole projects, such as reorganizing several modules under competing requirements. Opus excels at working on its own on complex projects for extended periods. It can carry a multi-step process forward and navigate differing requirements with little human intervention, which fits a worker that nobody supervises step by step.

*Rationale.* Splitting the work lets each component be optimized for its own requirements while overall cost and performance stay under control.